Do not treat an unfiltered remote session list as full coverage of a project. In the Claude Compliance API, `GET /v1/compliance/apps/sessions/remote` (sessions that run in the cloud) omits some sessions when it is called without `project_ids[]`. That unfiltered call is nonetheless the workaround after the filter is refused with a 400 for a classic project or for exceeding 5,000 sessions. Each returned session names the project it belongs to, so the client keeps those whose `claude_project_id` equals the ID it is looking for.